**Can a follow-up from the user ride along as a text block?**

*Total beginner with async tools. Claude's code is mid-run, and my user just added "also check the staging branch". I figured I'd tuck it under the tool result.*

Not yet. On the Claude Messages API, the next `user` message can contain only `tool_result` blocks for as long as any of these is unfinished:

- a server tool call
- an MCP connector call
- a run of Claude's code (programmatic tool calling)

Store the staging request in your application and send just the tool results for now. After each response, check whether any of the three is still unfinished. Once a response leaves none of them open, send the user's saved text.